**Q: First time asking Claude for board materials from our program data. What does a good prompt actually include?**

The example prompt in Claude Academy's "Visualize program data" use case is a useful model, and it covers four things:

- **The data.** It lists the six programs in the uploaded CSV and its columns, such as completion rates, satisfaction scores on a 1-5 scale and cost per participant.
- **The deliverables.** It asks for an Excel dashboard with multiple analysis sheets and a PowerPoint presentation of 8-10 slides.
- **The priorities.** It says the board cares most about program satisfaction, completion rates and demonstrable learning outcomes.
- **The design.** It requests consulting-firm quality with colors that feel professional but warm, since the organization is a health nonprofit.

You can follow the same structure in the Claude app with your own programs and metrics.